Before building a tool that manages how much each member may spend, a developer should confirm what kind of organization the tool will run against. If it is a Claude Platform (Claude Console) organization, the Spend Limits API is not an option. If the organization is on a Claude Enterprise plan, that API is available, since Claude Enterprise organizations are the only ones it serves.